**Q: Before I spend time on it, what should I be able to do after finishing "Putting It All Together" in the AI Fluency for Creative Work course?**

That Claude Academy lesson sets three learning goals. By the end, you should be able to trace the full analytical flow, starting from an articulated account of your practice and ending in documented decisions. You should also be able to assemble a personal AI use policy that reflects your specific practice. The third goal is to stress-test that policy against realistic situations, and the lesson's exercise has you do this with three real ones.